The plan at a kayak-tour booking company was to buy time: if changing a security sign-off is blocked, re-save the current answer so that its expiry moves out, then sort out the change later.

That workaround fails on the Security posture page in claude.ai. When the page refuses to save an attestation with a message about its comment, it makes no distinction between selecting another value and renewing with the same value. Both get the same refusal, since either save might delete a comment hidden from the member. The attestation stays as it was, and if it has an end date, the refused renewal leaves that date in place, so the attestation ends when the date arrives. The team should follow the message instead: contact the Anthropic account team for a comment the organization cannot see, or reload the page for a comment that couldn't be loaded.